**Why the advisor reminder lands before the second turn**

After one assistant turn, an executor model has typically gotten its bearings on a task without having locked in a plan. That window is what the default timing aims for when you remind an executor to use Claude's advisor tool (beta), which lets it consult a higher-intelligence advisor model. In the Python agent loop, the reminder is appended at the end of the preceding turn, and only if no advisor call has happened:

```python
if turn == NUDGE_TURN - 1 and not advisor_called:
    messages.append({"role": "user", "content": NUDGE_TEXT})
```

The application constant that sets this timing is `NUDGE_TURN`, and its default is 2.